A dreaming workflow in Claude Managed Agents involves three types of call, and each has its own beta header. A dream is a research preview job that reads a memory store and past sessions and writes a reorganized store.

| Call type | Beta header |
| --- | --- |
| Dream endpoints | `dreaming-2026-04-21` |
| Session calls | `managed-agents-2026-04-01` |
| Memory store calls | `agent-memory-2026-07-22` |

The SDK picks the matching header for each call.